**I attached a 12 MB PDF report in Slack and Claude answered as if the report wasn't there. What happened, and how do I fix it?**

The PDF was over the limit. Claude Tag, Claude working in your Slack workspace, reads PDFs up to 5 MB each and images up to about 3.75 MB each. When an image or PDF exceeds its limit, Claude can't read it and answers from the rest of your message instead. For a large PDF, split it into parts under 5 MB or paste the text into the thread. For an oversized image, resize it. If you split the file, keep to 5 files per message, since Claude ignores any beyond the fifth.